**Why a Claude Code session shows `not deleted` or `kept <id>`**

Deleting a background session once removed its worktree even when a different Claude Code session was actively working there. Version 2.1.227 added protection: if another live session was running inside the worktree directory, neither the session nor the worktree was removed. Agent view, the research-preview screen opened with `claude agents`, marked the row `not deleted` and put the explanation in its footer. On the command line, the reason identified the other session by process ID and came with `kept <id>`, printed by `claude rm`.